**Telemetry and non-essential hosts in Claude Desktop**

Claude Desktop in Claude for Government does not contact Anthropic-bound telemetry endpoints. Besides the service hostname it uses for configuration and model inference, the app does reach a group of hosts classed as non-essential services. Blocking that traffic does not stop the app from running, but it then runs without icons, previews, and widgets.